**Can Cowork update my spec automatically before morning reviews so it reflects last night's thread?**

Yes, with a scheduled task. Either ask Claude to set one up or open Scheduled in the Claude Cowork sidebar, and have your customized skill run each morning. For example:

```
Set up a scheduled task for weekdays at 8am: re-read #checkout-redesign and Design/Checkout-Redesign and re-run /design-handoff, updating the spec file and listing any decisions that changed overnight.
```

Every weekday at 8am, that task re-reads the #checkout-redesign channel and the project folder, re-runs the /design-handoff skill from the Design plugin, updates the spec file, and lists the decisions that changed overnight. Swap in your own channel and folder names.